**A `hold_key` call arrives although you disabled it**

The correct reply is an error result. Removing a member from the definition that Claude receives does not promise that the name never shows up in a call from the browser use tool. Consider an application whose automation reads console logs but lacks low-level pointer and key-hold control. It sets `"enabled": true` for `read_console` and `"enabled": false` for `left_mouse_down`, `left_mouse_up` and `hold_key`, yet it still needs an error path for those three. All four settings sit in the `configs` object of a single `browser_toolset_20260801` entry in the Claude API request.